**What memory tools default to on a Bedrock agent**

Enabled, with the `always_allow` permission policy: that is how tools in the memory toolset are set by default on a Managed Agents agent on Amazon Bedrock. A configuration that changes these values and later drops the block does not go back to them, since the current value stays; an edit or a move of the list entry can still reset it. The block is `tools.memory_toolset_20261030.default_config` in the Anthropic Terraform provider's `anthropic_beta_bedrock_agent` resource.

```terraform
memory_toolset_20261030 = {
  default_config = { permission_policy = { always_ask = {} } }
}
```